A general counsel hopes that one command will scan the web for legal skills, tell her which is best, and set it up. The registry-browser skill of the Legal Builder Hub plugin, in Anthropic's claude-for-legal repository, states three things that it does not do, and they match her three hopes.

It does not search the whole internet, only the watched registries, which are the skill collections on the plugin's watchlist. It does not rate or review skills: it shows the SKILL.md, the file that defines a skill, and the user judges. It does not install anything either, because that job belongs to a separate skill named skill-installer. She can use registry-browser to find and read candidates, make her own choice, and leave the installation to skill-installer.